**Stopping one team from eating the whole allowance**

*Three teams share our Claude Platform organization, and one of them keeps crowding out the others. What controls exist per team, and could I give the favored team a higher ceiling than we have overall?*

Put each team in its own workspace, then set custom limits on each. Two kinds are available: spend limits, which cap a workspace's monthly spending, and rate limits, which restrict requests, input tokens, or output tokens per minute. They exist to protect against overuse and to share resources fairly.

On your second point, no. A workspace limit can hold a workspace below your organization's limits, but it can't raise those limits. The practical lever is to set tighter limits on the team that overuses.